**Q: How does Newfront cope with messy PDFs and older systems on the insurance professionals' side?**

Newfront's insurance management platform addresses both, according to Anthropic's case study on the company's use of Claude. For documents, the platform lets professionals process complex loss run documents, a type of insurance document, automatically. AI extracts structured data from them even though the PDF formats are inconsistent. For older systems, the platform transfers information between modern and legacy platforms, which eliminates manual data entry. The case study describes the industry's long-standing problem as brokers navigating complex documents, toggling between systems and copying data by hand.